**Comparison guide: the advisor on the Messages API and in Managed Agents**

Claude Platform offers an advisor model on two surfaces. The Messages API exposes it as a server tool. Claude Managed Agents (beta, header `managed-agents-2026-04-01`) exposes it as the `advisor` setting in an agent's `multiagent` block, where the session's primary thread consults it mid-turn to plan, get unstuck, or review work. On Amazon Bedrock, Managed Agents has no advisor models.

**If you are porting configuration:** expect fewer controls. The Managed Agents setting starts disabled, and its enabled form is `{"type": "enabled", "model": "..."}` with those two fields alone. It has no `max_uses`, `max_tokens`, or `caching` field.

**If you are porting result handling:** stop looking for `advisor_tool_result` blocks. Managed Agents delivers advice through thread events, specifically `agent.thread_message_received` on the primary thread. A parser that watches for tool calls will also miss consultations, which emit no `agent.tool_use` events. Because the platform builds the advisor's input, the session stream has no `agent.thread_message_sent` for it; that event type carries the advice only in the advisor thread's own event list.

**If you want to read the advice:** choose by model, since readability is the advisor model's policy and matches across surfaces.

| Advisor's results on the Messages API | What a Managed Agents client receives | Example |
| --- | --- | --- |
| Plaintext | Readable text | Claude Opus 4.8 |
| Redacted | `[{"type": "redacted"}]` | `claude-opus-5-6` |

With a redacted-result advisor, the agent still gets the full advice server-side. Check model compatibility before switching, as certain agent models pair only with redacted-result advisors.

**Whichever model you pick:** write the Managed Agents client to handle `text` and `redacted` blocks alike, since a policy may change with no API change. Advisor thinking never reaches the client, and an event you send that contains a `redacted` block gets a 400 validation error.